**My cluster's API endpoint listens on a port other than 443. What does the egress gateway config for self-hosted Claude Managed Agents need?**

Normally two values in `cma-values.yaml`. Print the endpoint's addresses and port first:

```bash
kubectl get endpoints kubernetes -n default
```

Put the addresses in `egress.gateway.apiServerCIDRs`, the list that describes the cluster's API endpoint. Because your port isn't 443, also set `egress.gateway.apiServerPort`.

There's one exception. If Amazon VPC CNI enforces network policy on your cluster, leave `apiServerPort` at `443`. In that case you add one more entry: run the command below, take its `CLUSTER-IP`, and add it to `apiServerCIDRs` as a `/32`.

```bash
kubectl get service kubernetes -n default
```